A platform engineer, Nikolai, audits several hundred packages on a large build server. His Claude Code job spreads the packages across many agents, but only 16 work at a time, so he has been splitting the list by hand across terminals.

That job is a workflow run, and its parallelism is adjustable in Claude Code v2.1.269 or later. The environment variable `CLAUDE_CODE_WORKFLOW_MAX_CONCURRENT_AGENTS` sets how many agents a single workflow run executes at once, anywhere from `1` to `256`:

```bash
export CLAUDE_CODE_WORKFLOW_MAX_CONCURRENT_AGENTS=64
claude
```

Nikolai should watch memory as he raises it. Each running agent's transcript stays in Claude Code's memory, so higher values increase memory use. The variable takes plain digits only, and an out-of-range value such as `500` or any other spelling keeps the default of up to 16 agents, fewer when Claude Code has fewer CPUs available.